**Confirming that a request hit the prompt cache**

A write followed by reads is the sign that prompt caching in the Claude API is doing its job. Suppose two customer questions arrive in a row with the same 3,010-token cached opening:

| Count | First | Second |
|---|---|---|
| `cache_creation_input_tokens` (written) | 3,010 | 0 |
| `cache_read_input_tokens` (read) | 0 | 3,010 |
| `input_tokens` | 9 | 12 |

The last row is small because it covers just what follows the `cache_control` marker, here the customer's question. All three numbers come back in the response's `usage` field.